**From caller to deleted version: the checks a removal session passes in EFS**

A customer-held Amazon S3 bucket for Enterprise Frontier Safeguards (EFS) gives Anthropic access through IAM roles defined in a Terraform setup file. For the transcripts and review roles, a source identity, a label that names the session's purpose, decides what a session may do. A removal passes four checks.

1. **Naming the purpose.** `AnthropicRolesNameTheirPurpose` allows `sts:SetSourceIdentity` when the caller belongs to Anthropic's AWS organization, fits the role's caller pattern, is not a role under a path, and picks an identity from the role's allowed list. This statement does not test `sts:ExternalId`.
2. **Assuming the role.** `sts:AssumeRole` needs a caller from Anthropic's AWS account with the right `aws:PrincipalOrgID`, the right `sts:ExternalId`, an allowed `sts:SourceIdentity`, and an ARN that fits the caller pattern and misses the pathed-roles pattern.
3. **Clearing the Deny.** `OnlyNamedRolesMayRemove` refuses the removal identity to every principal that is not one of the role's named removal callers.
4. **Acting on objects.** The role's inline policy limits the session to certain prefixes.

In the last step, `anthropic-efs-review-removal` on the review role may list versions (`s3:ListBucketVersions`) and erase them (`s3:DeleteObjectVersion`) under `review-cases/*`, `review-summaries/*` and `review-notices/*`. The review policy deletes nothing under `review-responses/*` and never grants `s3:DeleteObject`.

On the transcripts role, `anthropic-efs-transcripts-removal` holds the same two actions for `transcripts/*`. That role has two more identities: `anthropic-efs-transcripts` writes transcripts, and `anthropic-efs-transcripts-check` handles a probe confined to `transcripts/test-setup/*`. None of the three receives `s3:GetObject`.